**Q: I type fast and hate dropdowns. Can I just write `@api-worker` in Claude Code without choosing from the list? And what if two of my sessions ended up with the same name?**

Typing the mention by hand works, and the typeahead picker is optional. Session mentions, available in Claude Code v2.1.232 or later, tell Claude which of your sessions should get a cross-session message. If more than one live session answers to the name you typed, Claude asks which one you mean before it sends anything. One thing to remember when skipping the picker: a name containing a space, or characters beyond letters, digits, hyphens and underscores, needs double quotes that you type yourself, as in `@"release notes"`.